Over several months, Sofia split her Claude Code extension into many small files, each pulling in the next one. After she adds a few more, the extension no longer loads.

Her extension is a mod, whose code is called the hooks module. Claude Code writes a line that starts with the mod's name and `hooks module did not load:`, then gives a file's name and this reason:

```text
the engine ran out of stack linking the file and its imports
```

There are two possible causes: code in the hooks module is nested too deeply, or its chain of imports is too long. Sofia should look through the named file and the files its imports reach, then rewrite the most deeply nested code to nest less, or shorten the import chain. Someone who didn't write the mod should ask its author to fix it.